`Anthropic`, the official C# SDK for the Claude API, reaches cloud platforms through separate NuGet packages. `Anthropic.Bedrock` serves Amazon Bedrock, and `Anthropic.Foundry` serves Microsoft Foundry. `Anthropic.Aws` is for Claude Platform on AWS, which is available in beta. Google Cloud has two packages: `Anthropic.Vertex` handles Claude Models on Google Cloud (Google managed), and `Anthropic.GoogleCloud` handles Claude Models on Google Cloud (Anthropic managed) with a client that is in beta.